`allowedAdminConsoleOrgUUIDs` is a managed setting for Claude Code v2.1.336 or later. It lists the Enterprise Admin Console organizations whose settings a managed machine accepts when a developer signs in. A sign-in to any other Enterprise Admin Console organization is refused. The key doesn't limit claude.ai or Claude Console logins. Its value is a string holding one UUID or an array of strings holding several, and it is unset by default.

```json
{
  "allowedAdminConsoleOrgUUIDs": ["xxxxxxxx-xxxx-xxxx-xxxx-xxxxxxxxxxxx"]
}
```